**When Claude asks about a submodule, or a VS Code chat won't start**

If Claude pauses for permission before working in a submodule's worktree, the reason is that the worktree belongs to another repository that hasn't been trusted. If a Claude Code chat in VS Code doesn't start in a folder, even the home folder, check whether that folder is trusted, because chats start only in trusted ones. Both behaviors came with the December 9, 2026 release, Claude Code 2.1.341.